`/ip-legal:portfolio --update` is Mode 4 of the portfolio skill, part of the ip-legal plugin in Anthropic's claude-for-legal GitHub repository. The mode changes records in the portfolio register, the skill's working list of IP assets and their deadlines, and it has three sub-modes. A manual update records a filing that the user reports. A sync reconciles the register with a connected IP management system. A status change alters the state of an asset, for example by marking it abandoned.

```
/ip-legal:portfolio --update
```